**When file storage runs out in the Claude Files API**

An organization's file storage in the Claude Files API is limited by a quota. Once that quota is used up, an upload has to wait until some files are deleted to make room, after which it can be retried. The API signals this situation with HTTP status 400 and `error_code: "storage_quota_exceeded"`.